A release manager named Tomás keeps a deployment prompt saved in Claude Code. He wants it to run only when a person types it, and never because it was called programmatically during a session.

The setting he needs is `disable-model-invocation`, described in the command-development skill of Anthropic's plugin-dev plugin. His saved prompt is a slash command, a Markdown file whose YAML frontmatter holds its configuration. The field is a boolean, and it prevents the SlashCommand tool from calling the command programmatically. Its default is false, so a command that leaves it out does not have this protection. Tomás puts this at the top of the file:

```yaml
---
disable-model-invocation: true
---
```

The skill's guidance is to set the field when a command should only be invoked manually, which matches his case.